**How to find a Datadog metric and query it**

These steps follow the Datadog REST API reference in the datadog-api skill of Anthropic's claude-tag-plugins repository.

**1. Find the metric name.** Call `GET /api/v1/metrics` with `from` in unix seconds to list the metric names that are actively reporting. For tag-configured or queryable metrics, call `GET /api/v2/metrics`, which accepts `filter[configured]`, `filter[tags_configured]`, `filter[queried]` and `window[seconds]`. Skip `GET /api/v1/search` with `q=metrics:<prefix>`, because it is deprecated in favor of `/api/v2/metrics`.

**2. Check its tags.** `GET /api/v2/metrics/{name}/tags` shows the tags configured on the metric. `GET /api/v2/metrics/{name}/all-tags` shows every tag key and value actively reporting.

**3. Write the query.** The metric syntax is:

```
space_agg:metric.name{tag:val, tag2:val2} by {group}.rollup(method, interval)
```

Replace `space_agg`, the space aggregator, with `avg`, `sum`, `min`, `max` or `count`. Arithmetic like `a / b * 100` and functions like `rate()`, `diff()` and `ewma_10()` behave as they do in the Datadog UI.

**4. Run it.** `GET /api/v1/query` takes `from` and `to` in unix seconds along with `query`. The newer `POST /api/v2/query/timeseries` takes milliseconds and accepts multiple queries and formulas in one call:

```
{"data":{"type":"timeseries_request","attributes":{"from":<ms>,"to":<ms>,"queries":[{"data_source":"metrics","name":"a","query":"avg:..."}],"formulas":[{"formula":"a"}]}}}
```

Give each query a `name`, since the `formulas[]` array refers to queries by it. In the body above, `{"formula":"a"}` is a passthrough of the query named `a`.